Hana develops a desktop agent that loads instruction folders from disk. The app also lets its agent browse Model Context Protocol (MCP) resources as if they were files. She expects to write a second, separate loader for instruction folders that arrive from remote servers.

The MCP Skills Extension (SEP-2640, created 2026-04-23) is designed to spare her that work. It serves Agent Skills, which are directories of workflow instructions containing a `SKILL.md`, by exposing each file as an ordinary MCP resource. Beyond its three methods (`skills/list`, `skills/get` and the optional `resources/directory/read`), everything runs on protocol surface that already exists. A host that already handles MCP resources as a virtual filesystem, as Hana's does, can therefore consume skills served over MCP in the same way as skills on the local filesystem.